**Handling slow human responses in an Agent SDK application**

Some users may not answer an approval request or question within the time a process can reasonably stay alive. In the Claude Agent SDK this matters because a pending tool call is held until `canUseTool` (Python: `can_use_tool`), the application's approval callback, returns. An alternative lets the process shut down and pick the work up later from the persisted session, once the turn has finished with the stop reason `tool_deferred`. To get that behavior, register a `PreToolUse` hook that returns the `defer` decision.